A dental-practice software vendor pushes all files through one in-house uploader that applies its own encryption setting. A reviewer on a Windows laptop wants to use it to send findings on flagged Claude messages.

Both the uploader and the laptop need checking. In Enterprise Frontier Safeguards (beta), a response file answers a Safety Case, Anthropic's request to investigate messages, and it is valid only if it meets these format rules:

- It uses the bucket's default encryption, so the uploader's override must be off.
- It has no byte order mark. Windows PowerShell 5.1 adds one, and Anthropic then treats the file as no response.
- It's plain JSON of at most 256 kB.
- No key appears twice.

Anthropic doesn't announce that a file is invalid, so the reviewer should verify each point before uploading.